**Half our services use the Anthropic SDK and half use a homegrown HTTP client. Same recipe for nesting Claude API spans under ours?**

There are two recipes. Where you use the SDK, set up SDK tracing and make the call inside one of your spans, as in this Python example, which sends a message to a Managed Agents session through the `beta` namespace:

```python
from opentelemetry import trace

tracer = trace.get_tracer("my-service")

with tracer.start_as_current_span("summarize_issues"):
    client.beta.sessions.events.send(
        session.id,
        events=[
            {
                "type": "user.message",
                "content": [{"type": "text", "text": "Summarize the open issues"}],
            },
        ],
    )
```

Your span contains the SDK span, which contains the API span. Send all of them to the same observability platform so that it can show one trace.

For the homegrown client, copy the current span's trace context into the request headers yourself. The API reads it from the W3C `traceparent` header.